A custom system prompt can live on disk instead of in your Python code. The Claude Code CLI handles that case with its `--system-prompt-file` flag, and the Python Agent SDK maps to the flag when you supply `"type": "file"` together with a `path` to the prompt file. Neither key may be omitted from this dictionary, whose type is `SystemPromptFile`.

```python
from claude_agent_sdk import ClaudeAgentOptions

options = ClaudeAgentOptions(
    system_prompt={"type": "file", "path": "prompts/system.txt"},
)
```